Users of a screenwriting app want to watch a scene take shape as the assistant writes it. The developer already listens to the conversation's live feed and has been faking a typing animation once the finished text is in hand.

Claude Managed Agents (beta) offers live previews as an opt-in on StreamEvents, the endpoint that streams a session's events via SSE (server-sent events). The optional `event_deltas[]` parameter takes `agent.message` or `agent.thinking`, and supplying it opts in to `event_start` and `event_delta` events.

```
GET /v1/sessions/{session_id}/events/stream?event_deltas[]=agent.message
anthropic-beta: managed-agents-2026-04-01
```

The request also needs an `anthropic-version` header and an API key. For the scene text, `agent.message` is the value to pass, and the client then handles the `event_start` and `event_delta` previews. Passing `event_deltas[]=agent.thinking` opts in to previews of the agent's thinking.